**Q: Nearly everyone at our company needs the same Claude Desktop settings, pointed at our own gateway. Which setup should we pick, and will staff need Anthropic logins?**

An MDM profile fits well. For Claude Desktop on third-party (3P), the standard app plus a managed configuration that activates third-party inference mode, the MDM model suits organizations where one configuration, or a few group-scoped profiles, covers the fleet. The profile carries the full configuration to each device it targets. A profile that points at your own cloud provider or gateway needs no sign-in to Anthropic, so your staff don't need those logins. If per-user credentials or frequently changing settings would make per-group profiles unwieldy, consider a bootstrap server, an HTTPS endpoint you operate that returns each user's configuration.